`capabilities/summarization` is the summarization guide in Anthropic's claude-cookbooks GitHub repository. Titled "Summarization with Claude," it explores Claude's ability to summarize and synthesize information from multiple sources using various techniques. The guide has three parts: `guide.ipynb`, which is the main tutorial notebook; `data/`, which holds data files for examples and testing; and `evaluation/`, which holds evaluation scripts that use Promptfoo. Instructions for the evaluation are in `evaluation/README.md`.